**`UIStateManager` and missing WebSocket updates**

`UIStateManager` is the backend class for UI state in the email agent demo (anthropics/claude-agent-sdk-demos), covering template discovery, hot reload and database operations. When state updates are not arriving over WebSocket, verify that it is initialized in `server.ts`. Two further checks apply to the same problem: ensure that the WebSocket connection is active, and look through the browser console for WebSocket errors.